**Filling the gaps in a Claude for M365 export on a Mac**

Before a Mac is rebuilt or reassigned, running the Claude for M365 export script is only part of the job. An administrator should also quit Office and make a manual copy of every app's storage folder, for example Outlook's:

```
~/Library/Containers/com.microsoft.Outlook/Data/Library/WebKit/WebsiteData
```

The manual copy is needed because the macOS script, started with `/claude-for-msft-365-install:export-data`, leaves out two items: `claude-chat-history-second` and `claude-mail-style`.